**Chasing approvals with Claude Tag**

Claude Tag, used in Slack by mentioning `@Claude`, can chase an approval until it closes. Typical cases are a contract sitting with legal, a design review that has no comments, and a pull request waiting on a reviewer. While following the item, Claude nudges when the review stalls and posts when the state changes. For code approvals, the channel needs a code connection such as GitHub.